# Bug report: cost dashboard overstates Claude prompt cache reads

**Symptom.** For 300 million tokens read from the prompt cache, our Python dashboard shows $120 on Claude Opus 5.6 and $240 on Claude Fable 5.2. Both should show $60.

**Cause.** The estimator applies one rate to every model:

```python
def cache_read_price(input_price_per_mtok):
    return input_price_per_mtok * 0.10
```

A cache read is priced as a share of the model's base input price, and that share depends on the model:

| Share of base input price | Models |
| :-- | :-- |
| 2.5% | Claude Fable 5.2, Fable 5.1, Mythos 5.2, Mythos 5.1 |
| 5% | Claude Opus 5.6, Opus 5.5, Sonnet 5.6, Sonnet 5.5 |
| 10% | Other models |

**Check.** Opus 5.6 input is $4 per million tokens (MTok), and 5% of that is its listed $0.20 read price. Fable 5.2 input is $8, and 2.5% of that is also $0.20.

**Fix.** Look the share up by model, with 10% as the fallback for models outside the first two rows.

**Related items to verify.** The remaining Opus 5.6 rates per MTok are $20 for output, $5 for a 5-minute cache write and $8 for a 1-hour cache write. The Batch API takes 50% off input and output.

Matching read prices do not make the two models equivalent. Fable 5.2 lists at $8 input and $40 output, double the $4 and $20 of Opus 5.6. It defaults to `high` effort where Opus 5.6 defaults to `medium`, and its reliable knowledge cutoff is June 2026 against October 2026. What they share is a 1M-token context window, 128K max output, moderate latency and always-on adaptive thinking.